Access to 150 years of case law and 3,000 domain experts takes lawyers minutes, where manual searching through documents once took them hours. Anthropic gave this example in its December 9, 2025 article on enterprise AI agents. The product it described is CoCounsel, the AI legal platform that Thomson Reuters powers with Claude.